`base_url`, passed to the `Anthropic` constructor, points the Anthropic Python SDK at a different server, such as a test server. The value is a URL and can include a port, as in the example below with port 8083. The same setting is available without changing code through the `ANTHROPIC_BASE_URL` environment variable.

```python
from anthropic import Anthropic

client = Anthropic(
    base_url="http://my.test.server.example.com:8083",
)
```